"What risks does this company face?" is a question about one part of a financial report, so a Claude API application does not have to send Claude the whole document. If the report was divided into chunks beforehand, a search over them turns up the "Risk Factors" section, and that one relevant chunk goes into the prompt with the question. Searching chunks and sending only the match is how Retrieval Augmented Generation (RAG) operates.